A parser that stitches JSON fragments together sits in the code of a parking-permit assistant. Its author wrote it so that the interface could reveal the web address Claude is heading to, piece by piece. In practice the buffer always goes from empty to full in one step.

Nothing is broken. The browser use tool (`browser_toolset_20260801`) supports whole-input streaming only. When a Messages API response is streamed, the `input` of each member call, whether `navigate`, `left_click` or another member tool, arrives as one complete `input_json_delta`. No partial arguments come earlier.

The interface can show the address once that single delta has arrived. Adding the `fine-grained-tool-streaming-2025-05-14` beta header is no way around the limit: a request that combines the header with the browser toolset is rejected with an `invalid_request_error` before Claude runs.